**Since enabling ultracode in Claude Code I no longer get the `Large workflow` warning. What else gets skipped?**

Ultracode is the setting under which Claude plans a dynamic workflow (a script that orchestrates many subagents) for each substantive task. Turning it on counts as opting in to large runs, so three checks don't apply for as long as it is on:

1. The `Large workflow` warning doesn't appear on a workflow run.
2. The session's concurrent subagent limit isn't enforced for subagents that Claude spawns with the Agent tool.
3. In auto permission mode, you aren't asked to approve the first workflow launch.

The missing warning is therefore intended behavior. To leave ultracode, run `/effort ultracode off`.